**How to test that your Admin API client really pages**

A listing bug in Claude Admin API code stays hidden while an organization fits on one page. This procedure exposes it, given an organization with more than ten members and an SDK release from August 26, 2026 or later.

**1. Take a capped baseline.** Run `ant beta:organization:users list --limit 10`. The `ant` CLI returns at most ten members, because `--limit` itself caps the member, invite, workspace, workspace-member and API-key lists. Most other `ant` list commands read `--limit` as page size and cap with `--max-items`.

**2. Count members in your SDK with a limit of 10.** Correct auto-paging code reports more than the baseline.

- *Python:* loop over `client.beta.organization.users.list(limit=10)`; the iterator pages by itself.
- *Ruby:* the chain is identical, written `client.beta.organization.users.list(limit: 10)`, but count through `.auto_paging_each`.
- *C#:* call `client.Beta.Organization.Users.List(new() { Limit = 10 })` and count inside `await foreach (var u in page.Paginate())`.
- *Go:* the path has the same capitals as C#, with `ListAutoPaging` as the method:

```go
users := client.Beta.Organization.Users.ListAutoPaging(ctx, anthropic.BetaOrganizationUserListParams{Limit: anthropic.Int(10)})
for users.Next() {
	user := users.Current() // count or inspect
}
if err := users.Err(); err != nil { /* handle */ }
```

**3. Read the outcome.** A total that never passes ten points to single-page access. In Ruby, search for `.data`, which holds one page. In C#, confirm that `Paginate()` is being iterated. In Go, confirm that the loop runs on `.Next()` and `.Current()` and that `users.Err()` is examined afterwards, so an error is not mistaken for the end of the list.